**A linked customer with no token of their own**

If you are preparing an agent's sandbox and find that a linked customer has no OAuth access token to put in it, look at what they approved. Linked billing, part of the Claude Platform OAuth beta, provides per-customer access tokens so that a bug or leak can bill only that one customer. One group is excluded: customers whose approval covered nothing but the deprecated scope.